**Building a small admin panel for our uploads to Claude: an overview table, a details view and a remove button. Which Python SDK methods back those?**

The Claude Files API has one Python call for each part of that panel:

```python
import anthropic

client = anthropic.Anthropic()

files = client.files.list()                     # overview table
file = client.files.retrieve_metadata(file_id)  # details view
client.files.delete(file_id)                    # remove button
```

`client.files.list()` lists your uploaded files and returns the first page of results. `client.files.retrieve_metadata(file_id)` returns information about a single file. `client.files.delete(file_id)` deletes that file from your workspace. In the last two calls, `file_id` is the file's `id`, the value returned when it was uploaded.

Deleted files cannot be recovered, so a confirmation step on the remove button is worth adding.